Gareth is a novelist who dictates scene ideas to Claude on his iPhone during long walks. He has been sharing the audio with Anthropic and wants his own copy of it. His first thought was to run a second recording app beside Claude.

For audio he has already shared, exporting his Claude data does the job: any voice recordings he has shared with Anthropic are included in the download. Two limits apply. Audio that he didn't share has been deleted, since Anthropic keeps only the recordings a user chooses to share. Shared recordings are kept for 30 days and then deleted, so Gareth should export within that time. Sharing voice mode and dictation recordings is currently available only in Claude for iOS and Android, on Free, Pro, Max, and Ultra plans.